**A stale `betas` argument: three languages, three outcomes**

`betas`, left on a non-beta Models `list` or `retrieve` call, is no longer supported in the Claude SDKs for API version `2026-10-21`. What happens next depends on the language:

- **Python:** the call raises `TypeError`, and a type checker flags the argument.
- **PHP:** the call throws `Error: Unknown named parameter $betas`.
- **Ruby:** nothing is raised, but the `anthropic-beta` header is no longer set.

The fix in each case is to call the same method on the beta Models namespace, such as `client.beta.models` in Python and Ruby.